**One format for internal audit across all process owners**

Internal audit can receive controls documentation in a single format for the whole cycle even when different process owners prepare it. Each owner needs to work from the same narrative voice, control-ID scheme and risk and control matrix columns. In Claude Cowork those standards travel inside a custom skill, so the person who built one, for example `/controls-package`, shares it with teammates.